**Testing a Claude Tag federated connection from a direct message**

Someone who tests a federated connection by sending `@Claude` a direct message in Slack won't reach the API, because a direct message is a personal session. Moving the test to a channel where the connection applies and opening a new thread solves it, for example with:

```text
@Claude call GET /openapi.json on https://api.example.com and tell me what the API offers.
```

The sign of this mistake in Claude Tag is Claude reporting HTTP 403 with a reason beginning `request blocked: federated connections work only in agent sessions`.